After cloning her new team's repository, a data engineer opens `/config` in Claude Code to adjust how many agents a multi-agent job should use. The row she remembers, **Dynamic workflow size**, is missing, and her earlier choice no longer seems to apply.

She should look for `workflowSizeGuideline` in the settings files. This key sets the agent count Claude aims for in the dynamic workflows it writes. A value in any settings file, whether user, project, local or managed, takes precedence over the **Dynamic workflow size** choice, which Claude Code stores in `~/.claude.json`. While a settings file sets the key, Claude Code hides that `/config` row.

Her repository's `.claude/settings.json` might contain:

```json
{
  "workflowSizeGuideline": "medium"
}
```

The row stays hidden for as long as this file, or any other settings file, sets the key.